# Questions to answer before deleting a custom role in Claude Enterprise

**How is a custom role deleted?**
On a Claude Enterprise plan, custom roles are managed in **Organization settings > Roles**. Click the menu button on the role and select "Delete role."

**Who loses what?**
The role's permissions are removed from all groups it was assigned to. Members of those groups lose each permission the role granted, unless another of their roles grants the same one.

**What does that look like in practice?**
Roles are often layered, with a base role for common features and extra roles for specific ones. Take a member whose role is set to "Custom" and who belongs to two groups. "All Users" carries a "Standard Access" role with web search and memory, and "Engineering" carries a "Developer" role with Cowork and Claude Code. This member has all four capabilities. Deleting "Developer" would leave web search and memory, and would take away Cowork and Claude Code.

**How can I see what depends on the role?**
Use "View effective role," which shows combined access for a member or a group: every capability, admin permission, and connector, with the role that grants each. In **Organization settings > Groups** or **Organization settings > Members**, open the "⋮" menu at the right of the row and select it.

**What should I look for there?**
The modal lists the assigned roles. On its Capabilities tab, look for "Granted by [role name]" labels that name the role you plan to delete. On its Permissions tab, each admin area shows an effective level of No access, Can view, or Can manage, together with the granting role.

**Why is the option missing for someone?**
It appears only for Custom members with at least one custom role assigned through a group.